Which side of a conversation a block comes from matters for some content types when a Claude API prompt is cached. Documents and images qualify in user turns, whereas text, tool use and tool results qualify in both user and assistant turns. Outside the conversation, tool definitions and `system` content blocks qualify too. Any of them can be marked individually or picked up automatically, and both routes use `cache_control`. This Python request takes the automatic route:

```python
client = anthropic.Anthropic()

response = client.messages.create(
    model="claude-opus-5-6",
    max_tokens=1024,
    cache_control={"type": "ephemeral"},
    messages=[{"role": "user", "content": "Summarize this report."}],
)
```

A prompt this short is below the model's 512-token caching minimum.